At startup and then on an hourly poll: that is the schedule on which one Claude for Government application applies the settings administrators save on the Config page. It differs from Claude Desktop, which prompts members to restart for most changes and requires the restart after a deadline. The application that follows the startup-plus-hourly pattern is the Claude Code command-line tool.